**Q: So I handed Claude in Chrome one giant task with lots of parts, and everything is dragging. Full disclosure, I'm someone who never closes a tab. Anything I can do on my end?**

Yes, and both things you mentioned are worth changing. For performance issues in Claude in Chrome, start with the tabs: close the ones you don't need, which frees up browser resources.

Then look at the task itself. Consider breaking a complex task into smaller steps. For example, in place of one request that gathers information from several pages and then fills in a form, ask for the gathering first and the form afterward.